A nonprofit's grant-writing assistant ran on Claude Sonnet 5.5 with bare requests: a model, a token limit and messages. Its developer wants the same settings in force on Claude Opus 5.6 and changes only the model ID.

One setting shifts anyway. A Claude Opus 5.6 request that omits effort runs at `medium`. That is one level below the `high` default of Claude Sonnet 5.5, Claude Sonnet 5, and Claude Opus 5, 4.8, 4.7, 4.6 and 4.5. To keep the earlier level, set `output_config.effort` to `high` in the Messages API request:

```json
{
  "model": "claude-opus-5-6",
  "max_tokens": 4096,
  "output_config": { "effort": "high" },
  "messages": [{ "role": "user", "content": "..." }]
}
```

The field is `outputConfig.effort` in the Java and PHP SDKs, and `OutputConfig.Effort` in C# and Go. Another option is to test several effort levels on sample grant drafts before choosing one.